**I log token counts from each Claude API response for a dashboard. Can I add a column for code execution from the same data?**

Yes, it sits in the same object. Alongside `input_tokens` and `output_tokens`, the response's `usage` has a nested `server_tool_use` object, and its `code_execution_requests` field reports code execution usage:

```json
{
  "usage": {
    "input_tokens": 105,
    "output_tokens": 239,
    "server_tool_use": {
      "code_execution_requests": 1
    }
  }
}
```

Log the path `usage.server_tool_use.code_execution_requests`, which is 1 in this example. Billing uses a different measure: without `web_search_20260209` or `web_fetch_20260209` (or later versions) in the request, the code execution tool is charged by execution time, tracked separately from tokens.